In the Python SDK, `client.beta.compliance.review.cases.list` takes a time filter, a sort order, and a page size, and returns Safety Cases from the beta Safety Cases API (Compliance API). On the Claude API, the client authenticates with a Console Admin API key held in `ANTHROPIC_ADMIN_KEY`.

```python
import os
import anthropic

client = anthropic.Anthropic(api_key=os.environ["ANTHROPIC_ADMIN_KEY"])

cases = client.beta.compliance.review.cases.list(
    updated_at_gte="2026-11-23T18:15:34Z",
    order_by="updated_at",
    order="asc",
    limit=100,
)

for case in cases:
    print(case.id, case.status.type, case.updated_at)
```

The `for` loop requests further pages on its own. As a result, `limit=100` controls how large each page is and doesn't cap the loop at 100 cases.